**`CallWithBearerToken`**

`CallWithBearerToken` is an IAM action in the `aws-external-anthropic` namespace of Claude Platform on AWS. It works at the authentication layer, authorizing a principal to authenticate with an API key (a bearer token) rather than with AWS SigV4. No API route maps to it. Grant it together with the route-mapped actions the key holder should perform, such as `CreateInference` for `POST /v1/messages`.